The execution strategy for a set of parallel tool calls, meaning several tool requests in one Claude API response, should follow from the tools themselves. Three properties suggest that sequential execution might be better than concurrent execution: side effects, shared state, and ordering requirements. A tool such as `write_file` has a side effect. The API does not make this decision for ordinary tools; the developer weighs it according to what each tool does.